Text embedded in an image, or instructions written on a site Claude visits, can sometimes win out over the developer's own directions during desktop control, or push Claude into an error. Models that support computer use, `claude-opus-5-6` among them, have training from Anthropic to resist this, yet sensitive data and actions should still be walled off from Claude. The name for this computer use tool risk is prompt injection.